**What the 00-warmup breakout is for**

The `00-warmup` breakout in Anthropic's agent-sdk-workshop repository gives you practice at assembling an agent from parts. It stays on company briefings, the domain you already know from the workshop's guided demo. The workshop describes the shift as moving from a "guided tour" to "Lego assembly". You are meant to feel that transition in the warmup before you switch to a new domain such as support or SRE.